An esports league uploaded the wrong tournament's replays, and thirty helpers are now busily summarizing matches nobody cares about. The developer's first idea is a loop that shuts the helpers down one by one. In Claude Managed Agents (beta), those helpers are threads of a workflow run, the execution of a program that the agent wrote and the server runs in the background. The way to stop them is to ask the agent to stop the run.

Confirmation arrives on the session's event stream as `workflow_run.status_ended` with this `result`:

```json
{"type": "stopped"}
```

That value also appears when the session was archived, and those shouldn't be treated as the only causes. No thread cleanup follows: the server archives each thread by the end of its run, first stopping any that is still running or waiting on your client.